**Q: I've built a connector server and would love to see it in Claude's directory. How does that process go, and what label will it end up with?**

Begin with the connector pre-submission checklist, then submit your connector to the Claude Connectors Directory. Once the server is submitted, Anthropic scans it automatically for policy compliance. By default it is approved as a Community connector, the label for third-party connectors that Anthropic has screened but not reviewed in depth. After approval, you publish it yourself.

Anthropic may later escalate listings flagged as highly useful to Claude users to Verified review. That escalation is assessed automatically, and no separate application exists for the Verified label.